# Memo to a CISO: how to read "Passed" on the Claude Security posture dashboard

The new dashboard shows how our Claude settings compare with Anthropic's recommended security controls. Its numbers come from Security posture, a page in claude.ai, read through the Compliance API. Please keep one caveat in mind when you quote them.

Every control lands in one of four categories, and never in more than one: `passed`, `failed`, `not_attested` or `descriptive`. The count under `passed` mixes three situations:

1. The setting meets Anthropic's recommended value.
2. Someone recorded an attestation, meaning a personal statement about the control, with the value Completed (`completed`), which says the control is in place.
3. Someone recorded Accepted risk (`accepted_risk`), which says the control is absent and that we accept the risk of going without it.

In the third case an automatic or manual control is rated Passed for as long as the attestation is in effect, although the protection does not exist. Accepted risk and the remaining attestation value, Failed (`control_failed`), describe the same gap. They differ in that Accepted risk adds the organization's acceptance.

With the Compliance API enabled, we can look at this from two sides. An endpoint returns current results, which feed the dashboard, show the risks in effect and let us verify events we have stored. The Activity Feed delivers the changes that the page records. Those go to our security information and event management (SIEM) system, drive alerts on risky changes and tell us who accepted which risk, when, and until when. If a passed count looks high, ask for the list of accepted risks alongside it.